**"It's just a one-line change"**

A pull request lands at a company that makes recruiting software. It replaces the model name in a job-description writer with `claude-fable-5-2`, and the author asks for a quick approval. The reviewer wants to know what should happen first.

Moving existing code to Claude Opus 5.6, Claude Fable 5.2, or Claude Mythos 5.2 calls for reading the migration guides for that specific model's breaking changes. Here the target is Claude Fable 5.2, so the reviewer asks the author to compare the code with that model's breaking changes before merging.

A second check is conditional. Any organization that has a zero data retention (ZDR) arrangement should check the model's data retention requirements before using it. The reviewer adds both items to the team's upgrade checklist, marking the second as applying only where such an arrangement exists.